Marketplace endpoints in the Claude Enterprise Plugins API live under `/v1/organizations/plugin_marketplaces`. Through them, a caller holding an Enterprise Admin API key can read plugin marketplaces and set the default installation setting of an organization marketplace, which is the organization-wide value used by its plugins that have no setting of their own. No endpoint creates a marketplace, connects one to a repository or deletes one. An administrator performs those three steps in claude.ai. The Plugins API is not available to Claude Platform (Claude Console) organizations or to organizations with HIPAA readiness enabled.